A quality engineer investigating cracked brackets found plenty pointing at the vendor's material and nothing pointing away from it. He asks whether he can simply leave out the part of the handoff that lists contrary findings.

He cannot. The supplier-caused flag in the claude-for-manufacturing plugin requires the `evidence_against` field even when the list is empty. The reason lies in how the `root-cause-capa` skill works: it produces ranked candidate causal chains with supporting and contradicting evidence, and never a single unqualified verdict. If only supporting evidence reached `supplier-quote-request`, that skill would receive a confident claim built from a ranked hypothesis, which is how a supplier gets accused on half the picture. Where contradicting evidence does exist, each item goes in the list:

```yaml
evidence_against:
  - "Spindle load telemetry rose across the run on both lots, which a material-only cause does not explain (historian-20260901.csv)."
```